The MCP Progressive Disclosure Working Group prefers GitHub Discussions on its repository, `modelcontextprotocol/progressive-disclosure-wg`, over prolonged Discord threads. Meeting notes from its synchronous calls are also uploaded to GitHub Discussions for future reference. This follows from the group's principle of documenting trade-offs and discussions about organizing Model Context Protocol (MCP) primitives rather than dictating one specific implementation.